"How does my Load More button know when to disappear?" asks a developer at a veterinary scheduling company. Her screen lists the Claude Managed Agents sessions behind the clinic's booking assistant, and her workaround is to keep requesting more until a response comes back empty.

The response already carries the answer. On Managed Agents (beta) list endpoints that use the `page` / `next_page` cursor scheme, as most of them do, the `next_page` field holds the cursor for the following page. When no results remain, its value is `null`:

```json
{ "next_page": null }
```

The rule for the button has two branches. If `next_page` holds a value, show the button and send that value as the `page` query parameter when it is clicked. If `next_page` is `null`, the list is finished and the button can be hidden without another request.